**Opening the firewall is its own task**

When an organization lets Claude Desktop on third-party (3P) reach hosts for updates, telemetry, services, or optional features, it does so by allowing those hosts on its firewall, following the product's firewall rules. That work is easy to confuse with another list that has a similar-sounding purpose. The other list is the agent egress allowlist, and it is not the same as the firewall's allowed hosts.